A lab technician has one workstation and plans to run two agent sessions directly on it, side by side, each with its own saved memories. She asks whether anything could go wrong.

With Claude Managed Agents, it would. A memory store mounts at a fixed path on the sandbox filesystem. Two sessions on one unvirtualized machine would therefore read and overwrite each other's memories.

The self-hosted sandboxes README in Anthropic's `claude-quickstarts` repository (`managed-agents/self-hosted-sandboxes`) recommends one container per session as the way to run more than one session per host once memory is attached. The `docker-memory/` demo works this way: each Docker container runs the Python SDK's `EnvironmentWorker`, which downloads the session's memory store to `/mnt/memory/...`, syncs edits back and exits. That demo's README covers the mechanics.